Unable to delete a storage destination in the Claude Console? With Enterprise Frontier Safeguards (EFS, beta) on Claude Platform on AWS, that is expected after any workspace has begun using the bucket behind it. That use binds the customer-owned bucket to your organization, and the destination can no longer be removed. Decide which organization the bucket should serve before a workspace uses it, because the tie between bucket and organization is one to regard as permanent.